Outbound traffic from a ferry operator's servers is blocked unless someone lists the destination. A developer there is deploying a service that turns timetable changes into passenger announcements with the Claude API, signing in through Okta, and must tell the network team what to open.

Two destinations are needed, because Workload Identity Federation with Okta has two legs. First, the workload authenticates to Okta and requests an access token from the `/v1/token` endpoint of its custom authorization server, using the OAuth 2.0 `client_credentials` grant. Okta answers with a signed JSON Web Token (JWT). Second, the workload hands that JWT to Anthropic and receives a short-lived access token in exchange.

The request to the network team therefore names Okta's token endpoint, under `https://<your-domain>.okta.com/oauth2/<auth-server-id>`, and `api.anthropic.com`. The service must be able to reach both.